Nested blocks do the work when Ruby code consumes Claude's output incrementally during an automated tool loop: the outer block receives a stream, and the inner block receives that stream's events. A `case` statement then picks the accessor, `partial_json` for `Anthropic::Streaming::InputJsonEvent` or `text` for `Anthropic::Streaming::TextEvent`. The outer block attaches to `each_streaming`, called on a runner from `client.beta.messages.tool_runner(...)`, the Ruby SDK's beta tool runner.

```ruby
runner.each_streaming do |stream|
  stream.each do |event|
    case event
    when Anthropic::Streaming::InputJsonEvent then print event.partial_json
    when Anthropic::Streaming::TextEvent then print event.text
    end
  end
end
```